Async tools, the Claude Messages API feature for answering a slow custom tool call with `status: "running"` and sending its output later, don't pause the model. On Claude Opus 4.8 and newer models, which support the feature, Claude keeps working while the call runs. It can therefore call a risky tool, such as a deploy or a payment, before an approval or a check has passed. If a step needs one of those first, enforce the condition in your own code. Don't rely on Claude's reading of a tool result to hold the step back.